**Q: React-specific linting in the Vite scaffold from Anthropic's long-horizon coding agent demo. How?**

Install two plugins, `eslint-plugin-react-x` and `eslint-plugin-react-dom`. The React + TypeScript + Vite template README in the archived anthropics/riv2025-long-horizon-coding-agent-demo repository presents them as an optional addition. In `eslint.config.js`, import them as `reactX` and `reactDom`, then add two entries to the `extends` array: `reactX.configs['recommended-typescript']` enables the lint rules for React, and `reactDom.configs.recommended` enables the lint rules for React DOM.

```js
// eslint.config.js
import reactX from 'eslint-plugin-react-x'
import reactDom from 'eslint-plugin-react-dom'

export default tseslint.config([
  globalIgnores(['dist']),
  {
    files: ['**/*.{ts,tsx}'],
    extends: [
      reactX.configs['recommended-typescript'],
      reactDom.configs.recommended,
    ],
    languageOptions: {
      parserOptions: {
        project: ['./tsconfig.node.json', './tsconfig.app.json'],
        tsconfigRootDir: import.meta.dirname,
      },
    },
  },
])
```